**Why Claude apps gateway on Cloud Run needs no Cloud NAT**

Cloud NAT is absent from the Cloud Run example for Claude apps gateway because the gateway's public calls, to `accounts.google.com` and to Google Cloud's Agent Platform, leave for the internet directly and don't pass through the VPC. The connection to Cloud SQL, which has only a private IP, does use the VPC. The feature that provides this split is Direct VPC egress, configured at deploy time:

```bash
--network="$VPC" --subnet=cc-gateway-subnet --vpc-egress=private-ranges-only
```